Every turn of a pub-trivia host bot must produce an action, so its developer forces a tool call with a `tool_choice` of `any`. The bot also builds question packs in a slow background job, and its pause handler assumes such a job exists.

That assumption is unsafe. The wait tool (`wait_20261101`) belongs to async tools on the Claude API and lets Claude wait for a slow call's result. Once it is in `tools`, Claude, on a model that supports async tools, can call `wait` in any response, even with no call running. The wait tool also counts as one of the request's tools. Where forced tool use is allowed, `any` can pick it, and a `tool_choice` of `tool` can name it.

The handler therefore has to answer every `wait` call. With nothing running, it replies at once with an ordinary `tool_result`, and Anthropic recommends `No call is running.`